Claude 3 Opus was the model that stood out when Pelanor, maker of an AI-powered FinOps platform for cloud cost management, evaluated multiple AI models. In Pelanor's evaluation, as reported in Anthropic's case study, Claude 3 Opus showed superior performance compared with other leading models in four areas: instruction following, schema comprehension, optimal tool usage and integration with structured enterprise workflows. Pelanor then selected Claude as the foundation of its platform.